Loading `CLAUDE.md` files from additional directories became possible in Claude Code 2.1.20, a release of Anthropic's agentic coding tool. The directories in question are the ones specified via the `--add-dir` flag. Passing the flag is not sufficient on its own, because the feature also requires setting `CLAUDE_CODE_ADDITIONAL_DIRECTORIES_CLAUDE_MD=1`.